An identifier that starts with `tnl_` belongs to an MCP tunnel, and Terraform reports it as `id`. The tunnel's creation time appears as `created_at`. Its archive time appears as `archived_at`, which stays null for a tunnel that has not been archived. Both timestamps are RFC 3339 datetime strings. Together with the hostname in `domain`, these make up the read-only attributes of `anthropic_beta_tunnel` in the Anthropic Terraform provider.